Authorization numbers in Anthropic's Prior Authorization Review Skill take the form PA-YYYYMMDD-XXXXX, and the validity period is given as two YYYY-MM-DD dates. These values, along with any limitations, are allowed to be null:

```json
    "auth_number": "PA-YYYYMMDD-XXXXX" or null,
    "valid_from": "YYYY-MM-DD" or null,
    "valid_through": "YYYY-MM-DD" or null,
    "limitations": [...] or null,
```

They sit beside `outcome`, which reads APPROVED, DENIED or PENDING, and the `override_applied` flag. Together the six fields make up the `decision` object of the skill's final decision record, `waypoints/decision.json`.